**We use message threads and Resumable Messages. What changes if I enable server-side fallback?**

Both features have extra rules under this Claude API beta.

For message threads, `fallbacks` is all or nothing: send it on every request of the thread or on none of them. A turn written by a fallback model isn't stored in the thread, and the API might skip a fallback model.

For Resumable Messages, a fallback model doesn't continue from the point of interruption. It starts the interrupted text again. A request that resumes after `max_tokens` or after the server timeout gets no fallback at all, so handle a refusal on those resumed requests yourself.